**Replace IP Allowlist: time until a change applies**

Replace IP Allowlist, the beta Claude API endpoint `POST /v1/organizations/ip_allowlist`, overwrites an organization's allowed IP ranges, but the new list does not necessarily take hold at once. A change normally applies within about 15 minutes, and it can take longer. During that period, a range that was removed can still be accepted and a range that was added can still be refused. Wait before moving traffic to a newly added range.